**We're rolling out Claude in Excel and Outlook company-wide. Can IT actually oversee it, or is it a black box?**

IT can oversee it. Claude for M365 covers Claude for Excel, PowerPoint, Word, and Outlook, and enterprise administrators deploying it have two kinds of visibility. Before rollout, you can review the security architecture for the deployment mode you picked. After that, you can connect audit logs, usage analytics, and spend tracking to the enterprise tooling you already run. One condition applies: the built-in usage analytics and spend tracking cover users who sign in with their Claude accounts directly. If you connect through a third-party platform such as Amazon Bedrock or an LLM gateway, usage and spend come from your cloud provider's billing console and your gateway's logs.